**Prose, JSON or both: choosing the output format for a Claude Agent SDK agent**

The Claude Agent SDK lets an agent answer in free text or through structured outputs, where the model returns JSON checked against a schema that the developer defines. The right choice depends on who or what consumes the answer.

**A person will review the result.** Choose prose. It reads well in a terminal and keeps nuance. A 200-word briefing full of qualifications does not compress into five fields.

**A pipeline will consume the result.** Choose structured JSON. Prose is difficult to pipe into a downstream system, whereas validated JSON can be parsed with Python's `json.loads()` and passed directly to its destination, such as Salesforce, a dashboard or an alert system.

**People and pipelines both need the result.** Offer both formats. Anthropic's agent-sdk-workshop notes that many production agents do so, and it names two ways of arranging it:

- A `--format json` flag selects the structured form.
- A separate "export" sub-agent, meaning a second agent with a narrow job, converts the prose briefing into the structured shape.

As an example, consider an agent that writes briefings on customer accounts. If an account manager reads each briefing before a renewal call, prose serves that reader best. If the same findings have to populate a dashboard, the agent needs a schema and JSON output. A team with both needs can keep the prose briefing for the manager and add the flag or the export sub-agent for the dashboard.